**Crediting the requester in commits**

Wen wants commits made in Claude Code sessions to carry a trailer naming the engineer who started the work. A teammate suggests using the same value to decide who may fetch deploy credentials.

In a Claude Code self-hosted environment (public beta on Team and Enterprise plans), wrapper scripts run inside the session before Claude starts. They receive `CCR_SESSION_ACCOUNT_EMAIL`, the creator's email pre-extracted from the session token without signature verification. That makes it suitable for labelling such as Wen's commit trailers, and unsuitable for auth decisions.

For the credential check, the wrapper should verify `CLAUDE_CODE_SESSION_ACCESS_TOKEN` with the runner's own binary:

```bash
"$CLAUDE_RUNNER_CLAUDE_BIN" self-hosted-runner decode-token | jq -re '.act.sub'
```

The `decode-token` subcommand checks the signature and expiry only. It doesn't check `iss`, `aud`, or `ccr:role`, so when the decision depends on those claims the wrapper compares them explicitly from the printed JSON.